# Troubleshooting: an MCP server does not show up in Claude for Desktop

**Symptom.** You added a Model Context Protocol (MCP) server under the `mcpServers` key of `claude_desktop_config.json`, the configuration file that tells Claude for Desktop which servers to launch, and the server does not appear in the app.

**Check 1: file syntax.** Open `claude_desktop_config.json` and confirm that its syntax is valid.

**Check 2: the project path.** The path to your project has to be absolute. Replace a relative path with the full one.

**Check 3: a complete restart.** Closing the window is not enough. The application has not fully quit at that point, and changes to the MCP server configuration will not take effect. Quit it in the way that fits your operating system, then open it again:

| Platform | How to quit fully |
|---|---|
| Windows | Right-click the Claude icon in the system tray and choose "Quit" or "Exit". The icon may be tucked inside the "hidden icons" menu. |
| macOS | Press Cmd+Q, or choose "Quit Claude" from the menu bar. |
| Linux | Right-click the Claude icon in the system tray and choose "Quit", or run `pkill -f claude-desktop` in a terminal. |

**Where to look for evidence.** Among the log files that Claude for Desktop writes, `mcp.log` is the one with general logging about MCP connections and about connections that failed. It sits in `~/Library/Logs/Claude` on macOS and `~/.config/Claude/logs/` on Linux.

**If the server is still missing.** The MCP debugging guide covers better debugging tools and gives more detailed guidance.